A lab's analysis assistant has Claude edit Python scripts and CSV files. The developer wants a quick check after each edit that spots broken Python syntax and doesn't crash on other formats.

Edits made through the Claude API text editor tool (`str_replace_based_edit_tool`) should be verified afterward, and this Python helper is a starting point:

```python
import ast

def verify_changes(file_path):
    """Run tests or checks after making changes."""
    try:
        if file_path.endswith(".py"):
            with open(file_path, "rb") as f:
                ast.parse(f.read(), file_path)
            return "Syntax check passed"
        return "No checks defined for this file type"
    except (OSError, SyntaxError, ValueError) as e:
        return f"Verification failed: {e}"
```

A `.py` file is opened in `"rb"` mode and handed to `ast.parse`, and a clean parse returns "Syntax check passed". The lab's CSV files get "No checks defined for this file type". Any `OSError`, `SyntaxError` or `ValueError` is caught and returned as a "Verification failed" string that includes the exception text.